**Choosing how tool calls are approved in Terraform**

Whether a Managed Agents tool call is auto-approved or requires confirmation is expressed in the Anthropic Terraform provider through three optional attributes named `auto`, `always_ask` and `always_allow`. A configuration meets the same three whether it is defining a custom tool under `tools.custom`, setting toolset defaults under `agent_toolset_20260401.default_config`, or configuring the `write` tool. In each place they are nested inside a block called `permission_policy` on the `anthropic_beta_agent` resource.

```terraform
permission_policy = { auto = {} }
```